# Choosing between `date` and `starting_date` for skill usage

`GET /v1/organizations/analytics/skills`, the Claude API's beta Get Skill Usage endpoint for Claude Enterprise organizations (API key scope `read:analytics`), selects time in one of two ways. A request uses `date` or `starting_date`, not both. Each takes a UTC date in YYYY-MM-DD format, 2026-01-01 or later.

**Use `date` for a single day.** It returns skill usage for exactly that day.

**Use `starting_date` for a period.** It marks the inclusive start of a range and switches on rollup mode, in which each entity gets one row aggregated over the whole range.

## Closing the range

`ending_date` is exclusive and is valid only alongside `starting_date`. All of February 2026 is therefore:

```http
GET /v1/organizations/analytics/skills?starting_date=2026-02-01&ending_date=2026-03-01
```

The end can be at most 366 days after the start and no later than today. Leaving it out means today. That default is resolved once, when the first page is served, and the remaining pages of the sequence reuse it.

## Why rollup mode suits period totals

Adding up daily responses works for addable counters, and rollup mode sums those across days too. Distinct counts are different, because a person who used a skill on five days would be counted five times. Rollup mode never sums a distinct count where summing could double-count. Depending on the field, the range value is one of these:

- recomputed exactly over the window;
- approximate, with typical error under 2%;
- null;
- a per-day sum that is itself exact, used for creation-event counts, whose daily values cannot overlap.

Each field's own description states which treatment applies. A day-by-day trend calls for `date` requests, while a monthly figure per skill calls for `starting_date`.